Every Claude model has its own prompt cache, so retrying a refused conversation on a second model writes it to that model's cache, and writes cost more than reads. Suppose the first model read 100,000 tokens from cache, yet the retry reports `cache_creation_input_tokens: 0` and `cache_read_input_tokens: 100000`. Those tokens were shifted from the write counter to the read counter. That shift is what a fallback credit does on the Messages API (beta) when the refusal's token is accepted and `usage.fallback_credit` shows the status type `redeemed`.